The owner of an office-cleaning business fears that a quote might reach a prospect before she has approved it. She also dislikes messages that end with a long menu of next steps.

Two rules in the output template of the proposal-builder skill, from Anthropic's Small Business plugin, cover her case. The first tells Claude to end the owner's review with one send question, a single yes-or-change rather than a checklist of options. The template's made-up example closes this way: "Send to Dana for signature via DocuSign, or do you want to change anything first?"

The second rule is "Never send without an explicit yes." The template explains that a priced document commits the owner's money, their calendar and their reputation. The cleaning business owner answers one question, and under the rule nothing goes to the prospect until she says yes.